# A conversation between two admins about setting up HIPAA-ready Claude API access

**Priya:** We need to process protected health information, PHI, through the Claude API. How do we get HIPAA readiness turned on?

**Tom:** Two routes exist. An eligible organization can enable it in the Claude Console under Anthropic's standard Business Associate Agreement, the BAA. If we required a negotiated BAA, we would go through our account team.

**Priya:** Can every organization use the Console route?

**Tom:** No. One with a zero data retention (ZDR) arrangement can't use self-serve. And both routes are closed if Anthropic holds a record that the organization doesn't process PHI. That record gets added when a company makes that confirmation to obtain Enterprise Frontier Safeguards (EFS). The Console then hides the card, and PHI workloads have to run in a separate organization.

**Priya:** Which card?

**Tom:** **HIPAA compliance**, on the Data privacy page, `platform.claude.com/data-controls/privacy`. You need to be an organization admin with the HIPAA management permission. If the page has a dropdown menu at the top and no card, select **Organization**.

**Priya:** Suppose it's there but **Enable** is disabled.

**Tom:** Then contact Anthropic support or our account team.

**Priya:** And if I'm an admin, we never made the no-PHI confirmation, and the card still doesn't appear?

**Tom:** That goes to the Anthropic sales team. Anthropic executes the BAA and enables HIPAA readiness for us.

**Priya:** I'd like to switch it on as a trial and undo it next week.

**Tom:** You can't. Once HIPAA readiness is enabled for an organization it stays enabled, and an administrator isn't able to disable it.